A marketing analyst at a furniture retailer needs a report from several database tables but struggles to describe the query in a chat message. She would rather click through her options and see the result take shape.

The Playground plugin for Claude Code builds playgrounds, which are self-contained single-file HTML explorers with interactive controls, a live preview and a prompt to copy back into Claude. Its playground skill includes several templates, and the one that fits her case is data-explorer. It lives in the GitHub repository anthropics/claude-plugins-official at `plugins/playground/skills/playground/templates/data-explorer.md`.

The template is meant for playgrounds about data queries, APIs, pipelines or structured configuration. SQL builders, API designers, regex builders, pipeline visuals and cron schedules all fall within its scope. To enable the skill, she adds the plugin to her Claude Code configuration and then asks for an interactive playground.